A pull request for a home-brewing recipe tracker creates a user session on the line right after the Claude account token's signature is confirmed. One step is missing between those two lines. In Sign in with Claude (beta), Anthropic signs each ID token with ES256 or RS256 so that an app can check that the token is real, and a passing signature settles that question. The app's next job is to check the ID token's claims, the values that the token carries, such as `sub`. The order is signature first and claims second, whichever approach got the signature to pass: setting a library to ES256, switching the app to RS256 in the Claude Console, or verifying by hand. The tracker's developer adds the claims check after signature verification and before the session is created.